To request many endpoints concurrently in async Python and get every outcome back as a return value, share a single `aiohttp` session across the requests and await them together:

```python
async def fetch_all(self, endpoints: List[str]) -> List[FetchResult]:
    async with aiohttp.ClientSession() as session:
        tasks = [self.fetch_endpoint(session, endpoint) for endpoint in endpoints]
        results = await asyncio.gather(*tasks)
        return results
```

Here `fetch_endpoint` retrieves one endpoint and returns a `FetchResult` object describing it. This is the `fetch_all()` method that Claude proposed as its fix in the memory tool demo of the May 22, 2025 Claude Cookbook "Memory & context management with Claude Sonnet 4.6".